"Can the assistant find a stored note by keyword or by meaning, connect related records and show a history afterward?" An engineer building a research agent for a small architecture firm needs all of this, and she would prefer one package to several.

Perseus Vault, a persistent memory plugin for Claude, provides 122 canonical MCP tools, which an MCP host such as Claude Code can use. They handle entity storage, hybrid search, knowledge-graph traversal, a journal audit trail and state management. The hybrid search combines FTS5 with dense vector search, which addresses the first part of her question. Among the operations the tools cover are remembering, recalling, searching and linking entities, so related records can be connected. For the history, Perseus Vault keeps a bi-temporal journal with an audit trail.